# Worked Example: From a tfcompat Finding to a Local Reproduction

`tfcompat`, the breaking-change tool in anthropics/terraform-provider-anthropic, compares a provider built from checkout OLD with one built from checkout NEW. Suppose a run prints this:

```
✗ reference  anthropic_beta_agent  [validate] — parts/output.t0_49
      tools.agent_toolset_20260401.configs.name — Unsupported attribute: This object does not have an attribute named "name".
```

**Reading it.** The top line carries four items in order: the kind (`reference`), the resource type (`anthropic_beta_agent`), the stage (`validate`), and the file (`parts/output.t0_49`). Indented lines hold either Terraform's message or the values that differ; in this case it is an "Unsupported attribute" message.

**Why such a line appears.** `tfcompat` reports a workspace when NEW's outcome ranks worse on the order error > replace > update > no-op, or when the plans disagree on a value that OLD's plan already knew.

**Reproducing it.** The stage's workspace is under `-work/new/`, where `-work` is the directory option in `tfcompat [-json] [-terraform PATH] [-work DIR] [-seeds FILE] OLD NEW`. That path should be short, since its Unix sockets must stay under about 100 bytes. A `parts/` file is in `<stage>-parts-new/`, which for this finding means the `validate` stage's parts directory. Go there and use the tool's second form, `tfcompat serve CHECKOUT`, with the new checkout:

```sh
tfcompat serve NEW
```

Open a second shell in the same directory, run the `export` line that `serve` prints, and then run:

```sh
terraform validate
```

The alternative command is `terraform plan -refresh=false`, with `-destroy` added for the `destroy` stage.